A change to `slack` on `anthropic_beta_claude_tag_slack_channel` replaces the Terraform resource. The apply removes the old channel from Claude Tag for good, and the new channel receives none of its sessions, its memory, or configuration that Terraform doesn't show, such as the list of plugins. Prepare in two ways: inspect the old channel in claude.ai for that hidden configuration, and export any transcripts that you must keep. Transcripts name the channel by its agent ID. The Claude Tag API is in beta, for Claude Enterprise organizations only.